One access event from last Tuesday comes up in a meeting at a solar-installation quoting company, and a developer is asked whether that exact record really sits in Anthropic's signed history. A colleague adds a second question: is this everything?

The first question calls for an inclusion proof from Claude Platform's transparency log, a beta part of Access Transparency (available to eligible customers) that is read through the Compliance API. The proof shows that a specific event is present at its position, given by `transparency_log_leaf_index`, under a checkpoint, the signed statement of the log's size and root hash.

The second question needs a different read. An inclusion proof speaks only for an event that was served, and it does not show that the Activity Feed listed every leaf (log entry). The log's entry bundles contain every leaf, so the developer reads those for the complete set of committed events.